**How much does `hosting/server.py` do in the Claude Cookbook's "Hosting your agent" recipe? Is it a full backend?**

It is deliberately small: a FastAPI app in Python of about 100 lines. Its job is to run as a long-lived process that takes follow-up messages and resumes the right Claude Agent SDK session (one stored conversation) each time, and it does nothing beyond that. It exposes two routes, `GET /health` and `POST /sessions/{session_id}/messages`.

The important omission is authentication. The app includes none and trusts whoever calls it, so auth has to come from a gateway placed in front of it. The recipe's Kubernetes tier, tier 3, shows where that gateway goes.